**Q: If I forget the Anthropic API key, the Claude safety scan from anthropics/claude-plugins-community fails my build, doesn't it?**

It doesn't. The action in question is `scan-plugins`, which uses the `ANTHROPIC_API_KEY` secret, and when that secret is unset it becomes a graceful no-op. The practical result is that no review takes place.

With the key in place, `scan-plugins` acts as the policy layer of the repository's three plugin marketplace CI actions: it performs a Claude-based safety review of external plugins that have changed. Even then it is non-blocking by default. The gate role belongs to a different action, `validate-plugins`. The one permission that `scan-plugins` needs is `contents: read`. Its home repository is deprecated according to its README, which says that it will be archived and then deleted.